# Glossary: Stop Reasons Around a Budget in Claude Managed Agents

A Claude Managed Agents session can be created with a budget, which is a cap on its list cost. When the session or one of its threads goes idle, the idle event carries a `stop_reason`. Three values matter near the cap.

**`budget_reached`.** Spending has hit the cap. The platform runs its check ahead of every model request: it compares the list cost consumed so far with the cap and pauses the thread if the cap has been reached. The session is not terminated. It goes idle with this stop reason, and its work is paused rather than ended.

**`end_turn`.** The turn is over. On a thread, this value can hide a budget pause. If a thread's final request pushes spending past the cap and also finishes the turn, that thread's `session.thread_status_idle` event says `end_turn`, while the session still reports `budget_reached`. Threads that are paused by the cap each emit `session.thread_status_idle` with `budget_reached`, and these events are the earliest sign of the pause on the stream.

**`requires_action`.** A call is waiting on the client, such as a tool confirmation or a custom tool result. At the session level this value wins in a mixed state: when one thread waits on a tool ask and another is paused at the cap, the session reports `requires_action`, not `budget_reached`. The client responds to the ask as usual, since settling it does not trigger a model request.

**Session level and thread level.** `session.status_idle` describes the whole session, and `session.thread_status_idle` describes one thread. A client that needs to detect a budget pause reads the `stop_reason` on the session-level event, because the thread-level values can miss it.